During a code review, Samuel notices that his team's Zoom web app for customers includes two extra protections in its browser sign-in, while the overnight backend job has neither. He asks whether the backend job is missing something.

It is not, according to the OAuth flows guide in the Zoom plugin for Claude, part of Anthropic's knowledge-work-plugins repository. The two items are PKCE (Proof Key for Code Exchange, RFC 7636) and the state parameter. In Zoom's User OAuth flow, the browser-based flow for SaaS apps, the guide marks PKCE support as optional and the state parameter as recommended. For Server-to-Server (S2S) OAuth, Device Flow and the Chatbot flow, it marks both as not applicable.

The customer app uses User OAuth, so both belong there. The backend job uses S2S OAuth, where neither applies.